A bioinformatics graduate student named Tomás has a working container setup for his analysis code and asks which lines he must write to get Anthropic's coding CLI into it. He needs one entry in the `features` block of `devcontainer.json`, the file that configures the dev container. The entry points to the Claude Code Dev Container Feature from the GitHub repository anthropics/devcontainer-features, which installs the Claude Code CLI globally. The feature's README gives this example usage:

```json
"features": {
    "ghcr.io/anthropics/devcontainer-features/claude-code:1": {}
}
```

The key is the feature's address, `ghcr.io/anthropics/devcontainer-features/claude-code:1`, and the value is an empty object. Tomás should also check that Node.js and npm are available in his container, because the feature requires both.